**Exit code 1 from a `.ps1` status line script on Windows**

Exit code 1 is what a `.ps1` status line script ends with when an execution policy blocks it in Claude Desktop on third-party (3P) on Windows. The code appears in `main.log`, in a `sessionStatusLine` entry that says `ended with exit code`, and the status line above the message box stays hidden. If Group Policy allows only signed scripts, sign the script with a certificate each device trusts and add it to each device's Trusted Publishers store. If Group Policy turns scripts off, use a `.cmd` or `.exe` file.